A grant-writing assistant sells seats to nonprofits and sends their drafts to Claude through Amazon Bedrock. After a national charity asked whether retained prompts and responses could sit in storage it controls, a developer wrote a script that copies each exchange into the charity's bucket. The script only makes extra copies and has no effect on where the retained data is kept.

Enterprise Frontier Safeguards (EFS) addresses the actual request: it keeps retained prompts and responses in storage that the customer controls. A company that serves Claude to its own customers, called end customers, through Amazon Bedrock offers it by becoming an EFS platform. That involves applying, waiting for Anthropic's approval and enrolling the AWS account in `anthropic-efs-platform`.

Two limits apply. Only the models that EFS covers are included, and EFS must not be used for traffic that includes protected health information (PHI).